**Q: Vendor numbers are fine, but what did actual customers say about Graphite Reviewer?**

Anthropic's case study quotes three customers of Graphite Reviewer, the Claude-powered AI code reviewer from developer platform Graphite. Nik Koblov, Head of Engineering at Ramp, said: "The AI reviewer's automatic comments catch subtle errors before they become bugs, helping us maintain quality without slowing down." Ben Kraft of Notion called it "impressively high-signal" and said it had already caught several real bugs before they reached customers. Brian Michel of The Browser Company said it "strikes a good balance between showing problems and not being annoying," and that he is able to iterate faster with it.